A shop president once saw cycle times slip into a customer's copy and wants a check before anything leaves.

The quote-build skill in Anthropic's Claude for Manufacturing plugin has Claude read the customer quote block alone and reject it if it holds:

- any hours figure, or any low, expected or high range
- any rung, path or source of an hour
- a cutting-data basis label (`plant_library`, `estimator_entered`, `fusion_default`)
- any variance, `probable_standard`, or anything from `cost_down_proposals`
- any rate value, or a figure that is one times something
- the word "margin" in any form
- a description of the pricing rule used
- any customer's name but the addressee's

A rejected block is rewritten before anything is sent, not annotated. The full list is in `shared/secret-config.md` under "The outbound document check".